# Decision guide: should an MCP client call `server/discover`?

In version 2026-07-28 of the Model Context Protocol (MCP) specification, `server/discover` returns a server's identity, capabilities and supported protocol versions. Implementing it is mandatory (MUST) for servers, while sending it is left to the client. These questions settle whether a given client should send it.

**Does the client connect over stdio and support both modern and legacy servers?**
If so, it SHOULD send `server/discover` before anything else. A modern server reads `_meta` on each request, and a legacy server expects the `initialize` handshake. The stdio transport has no per-request HTTP status code that could trigger a fallback from one style to the other, so the discovery call acts as a backward-compatibility probe.

**Does the client want to show what a server is and what it offers?**
Here the call is a convenience. One `server/discover` response supplies identity, capabilities and supported versions together. A client can present the supported capabilities from that response, with no need to probe through three separate calls to `tools/list`, `prompts/list` and `resources/list`.

**Does neither case apply?**
The client may leave discovery out and invoke any RPC (remote procedure call) inline. The cost is an error path: when the server does not support the protocol version that the client requested, the client has to handle `UnsupportedProtocolVersionError`.

| Client situation | Use of `server/discover` |
|---|---|
| stdio, supports modern and legacy servers | SHOULD send it first |
| Presents server information | Optional, and useful as a single request |
| Only needs to invoke an RPC | May skip it and handle `UnsupportedProtocolVersionError` |